# Code review: a shell script that swaps Claude Code plugins

Submitted script:

```bash
claude plugin uninstall formatter
claude plugin install my-plugin
echo "swap complete"
```

**Comment 1: check the uninstall result.** Claude Code stops an uninstall when a settings file may still enable the plugin, and `claude plugin uninstall` then exits 1. With `--json`, the result carries `failureCode: "settings_still_on"`, which a script can detect:

```bash
if ! out=$(claude plugin uninstall formatter --json); then
  echo "$out"
  case "$out" in
    *settings_still_on*) echo "Fix the settings file, then uninstall again" ;;
  esac
  exit 1
fi
```

**Comment 2: have someone read the message before retrying.** The `"formatter" was not uninstalled:` message identifies a settings file and a cause. The entry may have survived a write that reported no error. The write may have failed, with the reason in parentheses. The file may exist but be unreadable as settings, as with invalid JSON. Or the project or local settings file went unread because it, or its `.claude` folder, links to a network location or couldn't be checked. Someone has to repair or replace that file, or remove the plugin's `enabledPlugins` entry from it by hand, and then rerun the uninstall.

**Comment 3: one variant isn't about settings.** When the text after the colon starts with `installed_plugins.json`, the cause is content in that file which the installed Claude Code version can't read.

**Comment 4: mind the version for the install line.** `claude plugin install` needs the marketplace registry, `~/.claude/plugins/known_marketplaces.json`. Before v2.1.246 the command didn't report a failure to load that file.